**Making the API enforce that a customer's ID is always sent**

To have Claude Platform refuse inference traffic that forgets an end customer's user profile ID, or names the wrong customer, tie a workspace to that user profile. Requests through the workspace are then rejected unless they carry the matching `uprof_` value. Consider the downside first: deleting the user profile requires archiving the workspace beforehand, a step with no undo. The field that makes the attachment is `user_profile_id`, accepted by both Create Workspace and Update Workspace.